**Stop pasting the same definition into every repository**

Kenji maintains a dozen services for a ticketing startup. The same named definition appears in each service's review policy, and whenever it changes he edits twelve files by hand.

Claude Approvals lets repositories share a local, a definition that a policy file names and that is referenced as `"@name"`. Kenji defines the local once in the organization's policy file, the `.claude/approvals.yml` in the config repository, and merges it there first. After that, he writes the reference in each repository's policy file. For a local named `reviewers`, the reference is `"@reviewers"`.

Removal runs in the opposite order. Before Kenji deletes a shared local, he has to remove the references to it from the repositories' policy files. If any remain, Approvals refuses those policy files.